**We have a stack of supplier spec sheets to merge into a comparison table. Could a cheap model do the reading while something else catches its mistakes? Looking at Claude Managed Agents.**

Yes, as an extract-verify-finalize pipeline in one multiagent session (beta). Three roles cover it:

- A fast extractor agent, for example on Claude Haiku 5.5 (`claude-haiku-5-5`), writes one JSON file per spec sheet.
- A verifier agent checks each JSON file against the document it came from.
- The lead applies the corrections and writes the final table to `/mnt/session/outputs/`.

Threads share the container's filesystem but not each other's conversation, so every task needs its input and output paths. This shape is for work that splits into many pieces. An agent that answers questions one at a time should work out each answer itself, without a roster of checkers.